Before agreeing to anything, the cloud engineer at a regional newspaper wants to read exactly what permissions will be created in the paper's AWS account. The paper uses a newsroom research tool built on Claude and plans to hold its own Amazon S3 bucket.

For Enterprise Frontier Safeguards (EFS), the Amazon S3 setup for a customer-held bucket comes as a seven-role CloudFormation template and a Terraform file. Anthropic's documentation carries copies of both that show each role's full policy, so the tool's developer can point the engineer to them ahead of time.

Those copies are for review only. They show `o-xxxxxxxxxx` in place of Anthropic's AWS organization ID, so they must not be deployed or used for copying a trust policy. When the paper is ready, it runs only the file from the Create in AWS step of the **Connect storage** dialog box.